Fetching a JWT-SVID (identity token) in code, so an Anthropic SDK token provider can use it for Claude API Workload Identity Federation, requires a connection to the Idira Secure Workload Access (SWA) Agent socket. The address depends on the platform. Kubernetes pods use `unix:///tmp/swa-agent/public/api.sock`, reachable once a `hostPath` volume mounts `/tmp/swa-agent/public` at that identical path in the application container. VMs and bare-metal hosts use a different address. Either one goes in `SPIFFE_ENDPOINT_SOCKET`, shown here for a VM:

```bash
export SPIFFE_ENDPOINT_SOCKET="unix:///run/swa-agent/api.sock"
```